**Pre-write review in the litigation-legal cold-start-interview skill**

The cold-start-interview skill of the litigation-legal plugin (anthropics/claude-for-legal) requires a review step before Claude writes the practice profile, the CLAUDE.md file that stores the user's setup answers. Claude is to go through every captured answer and list any question that was skipped, answered with a placeholder, or produced a contradiction. It then says: "Before I write your practice profile, here's what's still open: [list]. Want to fill any of these now, or leave them as placeholders?" After asking, Claude is told to wait.